A developer maintains a contract-summary tool on the Claude API. To cut the wait, she plans to pick the fastest model first, then tune effort on the winner, then decide about thinking, and look at caching whenever time allows. She has an eval, a task set that scores the summaries, and an approved budget.

A measured latency search, which compares many speed changes on an eval, orders this work differently. Caching is measured first. Model, effort and thinking are then swept together, with no one of them settled ahead of the others.

Each combination of model x effort x thinking is called a configuration. One model at one effort level with one thinking setting is a single configuration, and changing any of the three makes another. The best configurations from this sweep are the ones on which sets of other changes are later tried.